**Remote coding sessions that never get cleaned up**

Priya manages laptops for a game studio. She set a limit on how long idle coding sessions stay, yet the sessions that engineers run on the build server over SSH are still listed months later.

In Claude Desktop on third-party (3P), `codeSessionRetentionDays` sets the idle period after which the app deletes Code sessions, but by default it skips sessions on an SSH host or in WSL. To cover them, Priya sets `codeSessionRetentionIncludeSshAndWsl` to `true` in the same configuration source that holds `codeSessionRetentionDays`. The key needs Claude Desktop 18.19841.0 or later, and each device should be updated before she adds it.

The engineers get no warning and no notice from the app, and it can't restore a deleted session. To stop deleting SSH and WSL sessions later, she removes the key or sets it to `false`.